**Q: I spotted "Ultracode" in Claude Code's `/effort` slider. Is that an effort level above `max`?**

It isn't an effort level. Effort levels such as `high` and `max` control how much the model reasons, while ultracode is a Claude Code setting that appears as a toggle in the same slider. With ultracode on, Claude orchestrates dynamic workflows for substantive tasks, at whichever effort level the session is running. The slider toggle, and keeping ultracode on at levels other than `xhigh`, require Claude Code v2.1.284 or later.

Ultracode is unavailable in two cases: when workflows are turned off, and when the model doesn't support `xhigh` effort. Opus 4.6 and Sonnet 4.6, for example, have no `xhigh` level, so ultracode isn't available on them.